With leadership aligned and oversight agreed, a clinical operations lead at a pharmaceutical company is ready to try AI on real work. He has a dozen candidate projects and needs a way to think about which ones deserve a first trial run.

The second step of Anthropic's three-step approach to AI adoption in life sciences, "Launch a pilot," fits his moment. In it, teams run carefully chosen pilots that show value quickly while building real expertise. That gives him two questions for each candidate: will it show value quickly, and will his team gain real expertise by running it?

Anthropic's Enterprise AI Transformation Guide for Life Sciences places this step after "Lay the foundation," which covers strategy, stakeholder alignment, and governance. It comes before "Scale impact," where the pilots that succeed expand across the business.